**Q: Setting up webhook delivery for MCP events: who creates the signing secret, and where does the subscription ID come from?**

The client side creates the secret, and the server supplies the ID. In the webhook mode described by the non-normative SDK guidance of SEP-3415 (MCP Events extension, created 2026-10-05), the client SDK works in this order. First it generates a secret with the `whsec_` prefix. Next it registers that secret, or the input from which it is derived, with the gateway. Only then does it call `events/subscribe` with `delivery: {url, secret}`, where `url` is the callback address to which the server will POST signed events. The response to that call contains the server-derived `id`, which is used for routing.